Show notes for a podcast are drafted by Claude, which reads a guest's biography page and looks up the episode through the studio's own function. The first reply names the page but carries none of its text, and the developer wonders where it went.

On the Claude API, `web_fetch` is a server tool that Anthropic runs, while the episode lookup is a client tool that the developer's code runs. When Claude calls both directly in one group of parallel calls, the fetch is deferred. After the code sends its `tool_result` blocks, the next response opens with the fetch's result block, `web_fetch_tool_result`. Claude's newly written content comes after it, along with a fresh `stop_reason` such as `end_turn`. With programmatic tool calling the timing differs: the `code_execution` result arrives only once that code completes, possibly several rounds later.